Knowing when to launch a workflow run and being able to launch one come from two different places in a Claude Managed Agents (beta) agent's configuration. The ability is granted by the `workflows` setting, which turns on dynamic workflows. The timing has to be written by the developer as an instruction describing the situations that warrant a run. Any agent with dynamic workflows enabled needs that instruction, and its home is a line in the agent's `system` prompt.